A solo practice or a small firm without a hierarchy has no internal chain to route a contract up for approval, and the Commercial Counsel plugin reflects that in setup. For such users, the `## Escalation` table in the practice profile lists consult triggers, meaning the points at which the lawyer brings in a colleague or outside counsel for a second opinion, in place of internal approval levels. Questions about the approval chain are dropped or recast accordingly. This branching rule is written into the `cold-start-interview` skill of `commercial-legal`, part of Anthropic's GitHub repository anthropics/claude-for-legal.